**I assumed I'd have to tell Claude Cowork each search to run. Do I need to babysit it through every step of research for a deck?**

No, step-by-step direction isn't needed. Once Claude Cowork has a starting point and access to your connected tools, it follows leads by itself. It pulls search terms out of what it reads, traces the people it finds to their updates, and traces those updates to the data they reference. Where two sources disagree, it reconciles them. Claude can keep that work going for as many steps as the task requires. By the time it starts on the slides, it is working from evidence that it gathered and cross-referenced itself. Your part is to connect the tools, supply the starting resource and tell it to work outward.